`google-search-console` is one of the components included in the Claude marketplace plugin Google Search Console by Markifact. It works with Google Search Console through Markifact. The listing gives its uses as search performance reports, AI search results, URL indexing checks and sitemap management. The search performance reports cover queries, pages, clicks, impressions, CTR and position.